To have Claude protect newly written data with an encryption key that you control, you attach a customer-managed encryption key (CMEK) to a workspace on Claude Platform, or add it to the organization on Claude Enterprise. Coverage applies to data written after the key takes effect. Neither form of the step has an undo, because Claude offers no way to take the key off again or to swap in another one.